"No, and tell the agent why" is the third option at the **Allow tool call?** prompt of `ant beta:sessions connect`, next to plain "Yes" and "No". Choosing it denies the call and lets you type a reason, which Anthropic's `ant` CLI places in the `deny_message` of the `user.tool_confirmation` event. The prompt takes over the input line whenever a tool call in the Claude Managed Agents session is waiting for approval, which happens under `always_ask` or under `auto` with no determination.